Reviewing a nonprofit's repository, security consultant Oleg asks whether a pull request could rewrite the very check that is supposed to hold it back. He also notices that clicking Approve isn't among the events that start the check.

Agent Approval Check, from anthropics/claude-code-action, uses `pull_request_target` and `issue_comment` because both run the workflow file from the base/default branch, so the PR under review cannot edit the check. `pull_request_review` lacks this property, since it runs from the merge ref, and the example workflow omits it. Native Approve reviews are picked up on the next synchronize event or `/approve` comment.

The tamper-resistance assumes the workflow file itself is protected. Anyone who can push workflow changes to the default branch can spoof any required status check, including this one, so Oleg recommends protecting `.github/workflows/` through branch protection or CODEOWNERS.